Claude Opus 4 is retired, with a single exception: Claude Models on Google Cloud (Google managed). Claude Opus 4.1 is also retired but has two exceptions, that same Google managed platform and Bedrock. The two models match on limits and price. Each has a 200K-token context window and 32K max output, and each has a base price of $15 per million input tokens and $75 per million output tokens.